Klaviyo's Claude marketplace plugin lists four tools that concern events and metrics:

```
get_events
get_metrics
get_metric
query_metric_aggregates
```

One of them, `get_events`, is named for events, and the remaining three are named for metrics. Metrics have both a plural and a singular `get_` tool, and `query_metric_aggregates` is the only tool among the plugin's 24 whose name begins with `query_`.